After running `/login` in Claude Code, a developer can end up with the gateway's own settings and without the organization's `hooks` and `statusLine` from the Enterprise Admin Console, whichever computer they use. The configuration that produces this has three parts: there is no identity provider, **Interactive sign-in** is in use, and **Gateway-managed Claude Code** is turned on.